**Why session titles run on Sonnet instead of Haiku on Google Cloud**

Generating a session title is one of Claude Code's background tasks, which go to the small/fast model. Ordinarily that is a Haiku-class model. Google Cloud's Agent Platform (formerly Vertex AI) is an exception: a given project or region may not have Haiku enabled, so Claude Code hands this work to the default Sonnet model. Getting Haiku back for background work takes a Haiku model ID that the project can access, placed in the `ANTHROPIC_DEFAULT_HAIKU_MODEL` environment variable:

```powershell
$env:ANTHROPIC_DEFAULT_HAIKU_MODEL = "claude-haiku-4-5@20251001"
```